**Q: My understanding is that the LSEG Connector in the Claude marketplace has tools for options and swaps, plus separate vol surfaces for currencies and equities. Correct?**

Correct on each point. The tool list for the LSEG (London Stock Exchange Group) Connector in the Claude marketplace includes `option_value` for options and `ir_swap` for swaps. It also has two volatility surface tools, split by market: `fx_vol_surface` for foreign exchange and `equity_vol_surface` for equities. Those two are the only tools with `vol_surface` in their names among the 20 that the listing shows. The listing supplies the names only and does not describe the inputs or outputs of each tool.